A systems administrator is checking a customized Cowork plugin and wants to see where the connection settings for the team's tools were written. She needs to know which file holds them, and whether the location is the same for every plugin.

According to the cowork-plugin-customizer skill in Anthropic's knowledge-work-plugins repository, the plugin's MCP config file is `.mcp.json` at the plugin root, unless `plugin.json` specifies a custom location. The order therefore matters: `plugin.json` is checked first, and the root `.mcp.json` is used only when no custom location is given there. Claude follows this order in Phase 4, when it updates the config after finding MCPs for the tools identified during customization. The administrator can retrace it by opening `plugin.json` before looking for `.mcp.json`.